**`default_config.permission_policy` for the agent toolset**

`tools.agent_toolset_20260401.default_config.permission_policy` is the default permission policy for tools in the `anthropic_beta_agent` resource, which the Anthropic Terraform provider uses to define a Managed Agents agent. The policy controls whether tool calls are auto-approved or require confirmation. Its default is `always_allow`. The example below sets `always_ask` in place of that default.

```terraform
tools = [{
  agent_toolset_20260401 = {
    default_config = {
      permission_policy = { always_ask = {} }
    }
  }
}]
```